`com.anthropic:anthropic-java:3.24.0` is the dependency string that brings the Anthropic Java SDK into a Gradle build. Its three colon-separated parts are the group `com.anthropic`, the artifact `anthropic-java`, and the version `3.24.0`. Passed to `implementation(...)`, it installs the Java library for the Claude API.

```groovy
implementation("com.anthropic:anthropic-java:3.24.0")
```